**Having one organization's settings reach the coding tool**

An endpoint manager at an engineering consultancy has configured the company's organization in the Admin Console. He wants those settings applied in Claude Code once a developer has signed in, and he has no managed settings file for Claude Code yet.

For third-party (3P) deployments, Claude Desktop v19.28495.1 (2026-12-15) added `allowedAdminConsoleOrgUUIDs` to Claude Code's managed settings. After sign-in, the settings of the Admin Console organization that the key names are applied, so he names his company's organization there.

Because his settings file is new, it needs one more entry to keep Claude Desktop's policy:

```json
"parentSettingsBehavior": "merge"
```